Hannah, an Owner in her company's Claude organization, took a bundle off the #sales-ops Slack channel and assumed Claude had no access left there. The next day, in a new thread, Claude still used a connector in that channel, and she suspected the removal had failed.

What she saw fits how Claude Tag stacks bundles, which are sets of access for Claude. A channel receives whatever applies at the **Slack** scope (every connected workspace and channel), then its workspace's bundles, then its own. Taking a bundle off a channel removes that channel's additions and nothing else. Bundles on the workspace or on **Slack** keep applying in the channel.

To trace the leftover access, Hannah should check the workspace's page and the **Slack** page on the **Channels** tab at `claude.ai/admin-settings/claude-tag`. A bundle applied at either level still reaches #sales-ops.